**Why stored RAG embeddings have a length of 1.0**

A two-number embedding that starts as [0.97, 0.34] is stored as [0.944, 0.331], a vector with a magnitude of 1.0 whose point lies exactly on the edge of a unit circle. An embedding here means the numerical form of a chunk of document text. Retrieval-augmented generation (RAG) pipelines built for Claude apply this scaling to every vector ahead of storage, and typically the embedding API does it automatically. The name of the scaling process is normalization.